**A guard script that fails but lets the command through**

An operations engineer wrote a safety script for Claude Code that ends with `exit 1` when it spots a forbidden command, as her other shell scripts do. Claude ran the command anyway.

The script is a hook, a shell command that Claude Code runs at a lifecycle event such as `PreToolUse`, and the code that blocks is 2. When a hook exits with any code besides 0 and 2 and prints no valid JSON output, the action proceeds on most events. The exception is a hook whose failure blocks the action, for example one with `onFailure` set to `"block"`.

Her fix is to write the reason to stderr and change the code:

```bash
echo "Blocked: forbidden command" >&2
exit 2
```

Exit 0 reports no objection. Certain events, `WorktreeCreate` among them, follow their own exit code rules, so the general behavior shouldn't be assumed for them.